How urgent is a broken bucket? A ferry operator's engineer is writing the runbook for an internal crew-rostering assistant and has penciled in "low priority, fix within the week."

That rating is too relaxed for a workspace with Enterprise Frontier Safeguards (EFS, in beta) on Claude Platform on AWS. EFS sends data to a bucket that the company owns, and while that bucket is failing, Anthropic can't write to it. The data doesn't wait indefinitely either. Whatever Anthropic hasn't recovered gets deleted about 1 day after that data was sent, which means a week-long outage can lose data for good.

The runbook's first line for this failure should therefore be to tell the company's Anthropic account team as soon as anyone notices that the bucket has stopped working.